**Decision guide: does Claude with the Benchling connector fit your preclinical work?**

The questions below help a researcher judge whether to bring Claude into the analysis of preclinical studies, and what to ask of it.

**Is your experimental data on a research platform such as Benchling?**
If so, Claude can connect to it directly. Complex experimental data then becomes something you query in plain language, phrased the way you would phrase a question to a coworker in the lab.

**Is manual compilation where the time goes?**
This is the task the workflow suits. Claude gathers data from multiple notebook entries and sources, works out comparisons across experiments, and produces polished reports. Compiling and validating across tools, which used to take days, takes minutes.

**Do you use Claude in a browser?**
The Benchling connector, the link between Claude and a Benchling workspace, is of the remote type. That means it works in Claude on the web.

**Do you need an understanding of the studies, or a document to submit?**
Both start the same way, with a request for a comparison of the studies you name. When the aim is to see how two designs differ, the comparison answers the question. When a regulatory submission is the aim, review the comparison first and then continue in the same conversation with a follow-up:

```
From these results, generate a Study Report that I can include in my regulatory submission.
```

The phrase "these results" refers to the comparison already in the conversation, so the report request belongs after that review.